At the end of the quarter, a facilities manager at an office park has to tell the landlord how much each of the car park's chargers was used. He wants the number of sessions and the energy delivered, broken down charger by charger, with a short summary he can forward. The chargers are on Monta, and the Monta plugin for Claude has a command that fits:

```
/charger-report
```

It pulls the Monta charger report, which shows sessions and kWh (kilowatt-hours, the unit of energy) per charge point, for a given team and period, and then summarises it. He runs it for his team and the quarter in question. The plugin has to be connected first, using a Client ID and Client Secret from Monta Hub and the `/monta:setup` command.